The unrecorded-CA exception in a Claude Enterprise MCP tunnel leak check lets an old or new certificate authority (CA) account for one certificate when the Owner compares the expected list with the tunnel's page. All three conditions must be true: a case for adding another CA that a proxy might still serve applies (a return to the old CA included), a running proxy might still serve that CA, and no record of its fingerprint exists. The Owner then revokes no certificate on the tunnel, contacts the Anthropic account team and still checks the tokens.